Lin runs the software side of a small catering business. She already has a container for her agent's saved notes, and now she wants to add one entry and then see the entries inside. She has been guessing at a top-level address for entries.

In the Claude API beta reference, each entry is a memory, the container is a memory store, and memories are nested under their store. The path therefore begins with the store's identifier:

```
POST /anthropic/v1/memory_stores/{memory_store_id}/memories
GET  /anthropic/v1/memory_stores/{memory_store_id}/memories
```

POST on this path is Create a Memory, and GET on the same path is List Memories. Lin fills in `memory_store_id` for both requests. She sends the POST to add her entry, then the GET to list that store's memories.